**Complaints and privileged legal content in Claude smart reports**

A session in which someone drafts a discrimination complaint with Claude receives no summary in a smart report once Claude identifies the subject. Harassment complaints, whistleblower reports, and privileged legal content about the workplace are handled the same way: they're limited to aggregate analysis, and no custom question may ask about them. On Claude Enterprise plans, where smart reports analyze how a team uses Claude, this group is the restricted topic labeled "harassment, whistleblower, or legal," and its protections can't be disabled.